**Travelers: number of employees with Claude assistants**

Travelers is the subject of an Anthropic customer case study titled "Deepening risk expertise through AI." According to that case study, Travelers has given Claude assistants to nearly 25,000 employees. Anthropic lists this figure among the headline results, written as "Nearly 25K: Employees with Claude assistants," and describes the expanded access as having had meaningful impact at the company.